**Can all my users share one approval callback?**

*My `confirm` callable for Claude's SDK browser toolset remembers what a person approved. I was going to build it once at startup and reuse it everywhere.*

Build a new one per toolset, and give every user a separate toolset. For the browser toolset (beta, Python and TypeScript SDKs), wrap the callable in a factory, `make_confirm()` in Python or `makeConfirm()` in TypeScript, so each invocation returns a callable holding no approvals. A shared callable would share its remembered approvals.

```python
from anthropic.tools.browser import BetaConfirmContext

def make_confirm():
    granted: set[tuple[str, str, str]] = set()  # empty on each factory call

    def confirm(context: BetaConfirmContext) -> bool:
        ...  # ask a person, record approvals in granted

    return confirm
```

Write `confirm=make_confirm()` each time you construct a toolset.